The checks in the anthropics/claude-plugins-official repository apply to the plugin folders stored in that repository. They do not cover plugins that are hosted in other repositories. Within `/plugins`, the folder for plugins developed by Anthropic team members, each pull request triggers a check of every folder, and this happens whether or not `marketplace.json` has an entry for that folder.